**Q: We never set `autoModeEnabled` in our third-party Claude Desktop deployment, but Code tab sessions now start in Auto mode. How do we stop that?**

Claude Desktop v2.9939.2 (2026-09-24) changed this third-party (3P) setting. Unless it is `false`, new Code tab sessions start in Auto mode where the selected model supports it. An unset key offers Auto mode in the Code tab, which previously required `true`. To keep Auto mode off, either set `autoModeEnabled` to `false`, or set `disableAutoMode` to `"disable"` in Claude Code's `managed-settings.json`. Cowork and Chat were unchanged. Only `true` offers Auto mode in Cowork, where sessions still start by asking before each action unless the user last picked "Automatically approve".